**`items.capabilities.thinking` in the `anthropic_models` data source**

`items.capabilities.thinking` is a nested, read-only block that the Anthropic Terraform provider's `anthropic_models` data source returns for each model in its `items` list. It describes the model's thinking support through two attributes. The Boolean `supported` says whether the model supports the capability at all, and the nested `types` attribute holds the supported thinking type configurations. The provider is public beta software, so breaking changes are possible.

```text
items.capabilities.thinking.supported   (Boolean)
items.capabilities.thinking.types       (Attributes)
```